# True or false? Claims heard in an upgrade planning meeting

A team running self-hosted Claude Managed Agents 0.14.0 on Kubernetes is planning its move to 0.20.0. Each claim below came up in discussion.

**"The 0.15.0 changes aren't ours, because we never ran 0.15.0."** False. A deployment on 0.14.0 or earlier makes those changes in addition to the ones for its own release. One older than 0.13.0 also follows `CHANGELOG.md` in the 0.13.0 archive.

**"We can keep `inference.attribution` for now."** False. That setting, or `CMA_INFERENCE__ATTRIBUTION`, stops the new server from starting and must be deleted. After 0.15.0, every model call to the Claude API carries session, agent, and environment IDs.

**"Our Deployment is named `cma-onprem`, so `earlierNames` is `true`."** True. The value in the server values file follows the name of the server's Deployment, and `cma-server` would mean `false`. With `true`, the team uses the earlier object names in commands.

**"We can drop `earlierNames` once this upgrade is done."** False. It stays for later upgrades.

**"If web tools are off, we'll always see an error."** False. Web tools are off by default after 0.14.0. An agent that names `web_search` or `web_fetch` and leaves that tool on can't start sessions, but other agents lose the tools silently. Turn on web tools if agents use them.

**"The session we paused individually could start running again."** True. To hold it, pause its agent before upgrading, knowing that doing so stops all of that agent's sessions.